# Decision Guide: How Detailed Should an AI Diligence Statement Be?

After using Claude or another AI tool on a deliverable, you may attach an AI diligence statement, which acknowledges AI's role and commits you to the final output. The right length depends on who will read it.

| Where the statement appears | Level of detail |
|---|---|
| Regulatory submission | Thorough |
| Internal strategy document | Can be brief |
| Full internal report | For example, 2-3 paragraphs with specifics on the review process |
| Executive summary slide deck | For example, 2-3 sentences with the essentials |

If you are drafting the statement with AI, adapting it to the audience is the third step, after describing the project and refining the first draft. Ask the AI to adjust the detail, or request a long and a short version together.

## Consider your field

Disclosure norms for professional AI use have not settled yet. Many fields nevertheless increasingly expect or require transparency about AI involvement, and regulated industries like life sciences, finance, and education stand out among them.

## What a strong statement has in common at any length

Strong statements share three characteristics. Use them as a test for both the long and the short version:

1. It is specific about what AI was used for.
2. It describes the human review process.
3. It makes clear who is accountable for the final product.

The third point takes little space. A sentence such as "I stand behind the final output" affirms your responsibility, and that accountability is what turns a disclosure of AI use into a commitment.